Session recap is a Claude Code feature that shows a one-line summary of what has happened in the session so far when you return to the terminal after stepping away. Claude Code generates it in the background once the terminal is unfocused and at least three minutes have passed since the last completed turn, so it is ready when you switch back. Recaps appear only after the session has at least three turns, and never twice in a row.